An MCP tunnel on Claude Platform, the research-preview link between a workspace and private Model Context Protocol (MCP) servers, can be created in three ways. You can create it in the Claude Console, you can create it through the API, or the setup hook of the Helm chart can create it for you during install.